Two housekeeping items belong on the checklist when a repository adopts the beta Anthropic Terraform provider. One is a file that should be checked in to version control, namely `.terraform.lock.hcl`. The other is the Terraform release that developers and pipelines use: write-only secrets need a sufficiently recent one, which sets the floor at Terraform 1.11.